**Q: I've built a few LLM pipelines on off-the-shelf models. Did Kepler stick to those, or did it train anything of its own?**

Kepler trained its own specialized models for recall, alongside the Opus 4.7 and Sonnet 4.6 stages in the pipeline of its financial research platform. Some of these models use Claude as the foundation, and some are proprietary to Kepler. According to Anthropic's April 30, 2026 article on the company, they scored 94% accuracy on tasks like mapping financial statement labels to standardized taxonomy codes. Other models achieved 38-46% accuracy by comparison. The article doesn't name those other models.